Bank reconciliations, accruals and flux analysis are examples of close work that can be handed to AI agents as multi-step accounting workflows, subject to review and approval by people. The product offering this is Rillet, the Claude-powered agentic ERP, whose Claude Marketplace listing presents the capability under the heading "Put agents to work on your close."